The root-cause-capa skill, part of Anthropic's Claude for Manufacturing plugin in the anthropics/claude-plugins-official GitHub repository, sets out its pattern checks in a reference file named pattern-checks.md. That file defines four of them. The first looks for statistical process control (SPC) drift on the relevant characteristic. The second asks whether failures cluster by some factor. The third looks for correlation with a maintenance event on the machine. The fourth concerns recurrence, meaning whether the problem has appeared before. CAPA in the skill's name stands for corrective and preventive action.